**True or false: four claims about where Claude classifier refusals apply**

A classifier refusal happens when a safety classifier declines a request, and the response carries no answer or a partial one. Judge each claim before reading the verdict.

**1. "Amazon Bedrock (bedrock-runtime) lists every model that Microsoft Foundry (hosted on Anthropic) lists."**
False by one model. For the Messages API, bedrock-runtime has eleven: Claude Fable 5.2, Claude Mythos 5.2, Claude Fable 5.1, Claude Mythos 5.1, Claude Fable 5, Claude Opus 5.6, Claude Opus 5.5, Claude Opus 5, Claude Sonnet 5.6, Claude Sonnet 5.5 and Claude Haiku 5.5. Claude Mythos 5 is the missing one.

**2. "Microsoft Foundry (hosted on Anthropic) matches Claude Models on Google Cloud."**
True. Messages API classifier refusals are available on both for twelve models: Claude Fable 5.2, 5.1 and 5, Claude Mythos 5.2, 5.1 and 5, Claude Opus 5.6, 5.5 and 5, Claude Sonnet 5.6 and 5.5, and Claude Haiku 5.5.

**3. "All three AWS-related platforms list classifier refusals in Managed Agents."**
False. Claude Platform on AWS lists them, in beta, and the Claude API is the only other platform that does. Both Amazon Bedrock platforms list just the Messages API, as do Google Cloud and Microsoft Foundry.

**4. "On Claude Platform on AWS, the Managed Agents beta covers fewer models than the Messages API."**
False. The two lists are identical: Claude Fable 5.2, Claude Fable 5.1, Claude Fable 5, Claude Opus 5.6, Claude Opus 5.5, Claude Opus 5, Claude Sonnet 5.6, Claude Sonnet 5.5 and Claude Haiku 5.5.